**Q: Zoho Books plugin for Claude: how many tools, and what are they called?**

There are four. The Claude marketplace page for Zoho Books (claude.com/marketplace/plugins/zohobooks) lists these tools by name:

- `ZohoMCP_executeTool`
- `ZohoMCP_getFeatures`
- `ZohoMCP_getSchema`
- `ZohoMCP_listTools`

All four names begin with the prefix `ZohoMCP_`. The plugin itself connects Zoho Books to Claude so that you can get answers from your accounting data and handle everyday tasks, such as creating invoices or recording payments, by chatting.